**`HookInput`, `HookContext` and `HookJSONOutput`**

`HookInput`, `HookContext` and `HookJSONOutput` are the types in the signature of a hook, a function that the Claude Agent SDK for Python calls on lifecycle events. All three are imported from `claude_agent_sdk.types`. A hook is async and takes `input_data` as a `HookInput`, `tool_use_id` as a string or `None`, and `context` as a `HookContext`. Its return type is `HookJSONOutput`.

```python
from claude_agent_sdk.types import HookContext, HookInput, HookJSONOutput

async def my_hook(
    input_data: HookInput, tool_use_id: str | None, context: HookContext
) -> HookJSONOutput:
    ...
```